`member_raised_count` and `member_lowered_count` belong to the `claude_artifact_moved` activity in the Compliance API feed (`GET /v1/compliance/activities`). They count the people whose individually shared access level, as given by the folder holding the Claude artifact and the folders containing that folder, was higher (`member_raised_count`) or lower (`member_lowered_count`) after the move than before. These two, along with `member_gained_count` and `member_lost_count`, are all absent when the counts could not be determined.